The `web_search` and `web_fetch` tools on self-hosted Claude Managed Agents can send text from a session outside the server. A search query may include session text, and that query reaches the search service used by the inference provider. A fetched URL may likewise contain session text, which can reach the site that the agent reads. This warning applies when deciding whether to turn web tools on.